Reading one matter's files while working on another is forbidden in Anthropic's claude-for-legal privacy-legal plugin unless `Cross-matter context` is set to `on`. With matter workspaces enabled, context and overrides come from the active matter's `matter.md`, and finished work is written to `~/.claude/plugins/config/claude-for-legal/privacy-legal/matters/<matter-slug>/`. These rules are among the instructions that the `pia-generation` skill gives Claude for producing a Privacy Impact Assessment.